**Q: Which beta string goes with `fallbacks`? I've seen a June one and a July one, and I assumed any dated version would do.**

Only two values are valid, and the right one depends on the form of the parameter. The Claude API's beta `fallbacks` parameter, which re-runs a refused request on another model server-side, comes in two shapes:

- The array form, such as `fallbacks=[{"model": "claude-opus-4-8"}]`, works with `server-side-fallback-2026-06-01` or `server-side-fallback-2026-07-01`.
- The scalar form, `fallbacks: "default"`, works only with `server-side-fallback-2026-07-01`.

Every other `server-side-fallback-*` string gets a 400 error. The July value covers both shapes. Here is the array form in the Python SDK:

```python
response = client.beta.messages.create(
    model="claude-fable-5-2",
    max_tokens=16000,
    betas=["server-side-fallback-2026-07-01"],
    fallbacks=[{"model": "claude-opus-4-8"}],
    messages=[{"role": "user", "content": "..."}],
)
```